# The Baseline Fallback Order, Written as Python

A Claude API cost baseline is whichever honest cost-per-task number is cheapest to obtain. The Python sketch below models that ordering. Its names are local to the example and it makes no API calls.

```python
def choose_baseline(has_reports, has_task_count, has_usage_logs,
                    has_eval, developer_approved_spend):
    if has_reports and has_task_count:
        return "free: report dollars / task count"
    if has_usage_logs:
        return "free: roll up logged usage per task"
    if developer_approved_spend:
        if has_eval:
            return "paid: run the eval"
        return "paid: replay a representative sample of real requests"
    return "estimate: code + Console bill figure, labeled as an estimate"
```

The first two branches use history and cost nothing. The `has_task_count` condition exists because usage and cost reports give dollars only. The number of tasks to divide by has to be supplied by the developer or found in the application's logs.

Both paid branches sit behind the approval flag. Before that flag can be true, the developer must have seen the expected cost, derived from token estimates and live pricing, and agreed to it. Running the eval is the usual paid route. Lacking an eval does not rule out a measurement: a representative sample of real requests can be replayed instead, with regular input, cache write, cache read and output tokens totaled per task. That replay is billed like any other API traffic.

The last line returns a result instead of raising an error. When the developer says no to the spend, the optimization pass carries on with a baseline worked out from the code and any bill amount visible in the Console, clearly marked as an estimate.